Nobody is present to type a prompt when a cron schedule fires, so the instruction has to be stored on the deployment ahead of time. Claude Managed Agents scheduled deployments (beta) keep it as an initial event, either `user.message` or `user.define_outcome`, and that event starts the work of each new session. With the Python SDK, a plain-text instruction is passed to `client.beta.deployments.create` through `initial_events`:

```python
initial_events=[
    {
        "type": "user.message",
        "content": [{"type": "text", "text": "Run the weekly compliance scan."}],
    },
],
```